**Porting guide: reusing an existing OAuth client module for Claude Platform OAuth**

A team that already has OAuth code for other providers can reuse its structure for Claude Platform OAuth (beta), but the client authentication layer needs review. The table maps what such a module might do to what `auth.claude.com` expects.

| If the module does this | Change it to this |
| --- | --- |
| Signs its own JWT for `private_key_jwt` | Obtain the JWT from the identity provider, which issues and signs it |
| Fills `aud` with the endpoint URL or the client ID | Use one value, the app's configured audience |
| Puts its own name in `iss` | Use the provider's issuer URL, exactly as registered through Workload Identity Federation |
| Sends an HTTP Basic `Authorization` header | Remove the header and move credentials to the body |
| Appends credentials to the URL | Move them to the body |
| Omits `client_id` when an assertion is present | Always send `client_id` |

The first three rows follow from the fact that the platform uses a variation of `private_key_jwt` (RFC 7523), not the method as is. The JWT that authenticates the app is called the client assertion.

The transport rows have different consequences. Credentials in a query string are rejected. A Basic header is never read for credentials, and the pushed authorization request (PAR) endpoint can refuse a request that includes one. The body itself may be JSON or `application/x-www-form-urlencoded`, provided that `Content-Type` matches.

A confidential client without assertion support has an alternative for its `POST` requests to the PAR, token and revocation endpoints: send `client_secret` and drop both `client_assertion` and `client_assertion_type`. A client that keeps assertions sets `client_assertion_type` to `urn:ietf:params:oauth:client-assertion-type:jwt-bearer`.